Sixty seconds is the planning figure, and it doesn't reset with each form or link: the clock begins with the tool call, and all elicitation requests in that call draw on the same minute. Expiring `requestState` after a minute would still be a mistake, because Claude may wait past it, so a remote MCP server should honor the answer and that state for four minutes or more after sending. These timings apply to MCP elicitation, the server's way of asking the person for input under specification 2026-07-28, in Claude Code on the web.